**Toolset images are never downscaled by the API**

Toolset images, the `screenshot` and `zoom` results of Claude's browser use tool (`browser_toolset_20260801`), are not downscaled by the Claude API. One that exceeds the model's image size limits is rejected, as is one over the stricter per-image limit that applies once a request holds more than 20 images. Your application resizes before returning the image, then applies the inverse factor to incoming coordinates. This Python function shows the second step:

```python
def to_viewport(target, factor):
    # factor: the amount the screenshot was scaled by, e.g. 0.75
    return round(target["x"] / factor), round(target["y"] / factor)
```